**In the Zoom plugin's React `LiveTranscription` component, I assume the enabled flag just stays false until a `caption-enable` event shows up. Correct?**

That is mistaken. The state is created with `useState(false)`, but the component, from the Zoom plugin's example for the Zoom Video SDK for Web, asks the SDK for the current status as soon as its effect runs. It obtains the transcription client from `client.getLiveTranscriptionClient()`, then inside `useEffect` reads `isLiveTranscriptionEnabled` from the status object and stores it in `isEnabled`:

```typescript
const transcriptionClient = client.getLiveTranscriptionClient();

// inside useEffect
const status = transcriptionClient.getLiveTranscriptionStatus();
setIsEnabled(status.isLiveTranscriptionEnabled);
```

So `isEnabled` reflects the reported status without waiting for an event.